**Matching finished threads to Claude's tool calls in Python**

*Fairly new to concurrency. If two test runs are going at once in my async tool loop, how do I know which output belongs to which call from Claude?*

Key your bookkeeping by `tool_use_id`, the ID that every `tool_result` carries back to the Messages API. Submit the slow function to a `concurrent.futures.ThreadPoolExecutor`, which returns a future (a handle for the pending output), and store it under that ID:

```python
from concurrent import futures

executor = futures.ThreadPoolExecutor()
running: dict[str, futures.Future[str]] = {}

running[tool_use_id] = executor.submit(run_tests, package)
```

Here `run_tests` is your slow function and `package` is its input. The `running` dict now lists every call that has no final result yet. When a future finishes, its key is the ID for the final `tool_result`. After submitting, answer the call with `"status": "running"`.